**Deleting a Claude project from inside it**

"Delete" is available from within a Claude project itself:

1. Navigate to the project.
2. Click the three dots ("...") next to the star.
3. Select "Delete."
4. Confirm in the pop-up by clicking "Yes, delete."

The star is the icon in the project's upper right corner used to star it for quick access. Archived projects must be unarchived before they can be deleted.